**Q: I assumed that forcing single sign-on was an Enterprise-only thing. We're on Team. Can we make everyone who uses Claude Desktop log in through our identity provider?**

You can. Both Team and Enterprise organizations can require SSO (single sign-on) for all users.

Setup guidance exists for two protocols. SAML configuration is covered in [Setting up SSO](https://support.claude.com/en/articles/13132885-setting-up-single-sign-on-sso), and OIDC setup is covered in the [Claude Enterprise Administrator Guide](https://claude.com/resources/tutorials/claude-enterprise-administrator-guide).

If your network is filtered, note that SSO also needs third-party hosts, which Claude Code's network configuration guidance lists. Plan-level details are in Claude Code's authentication guidance.